Same model ID, same system prompt, same tools, untouched messages: the developer of a freight-quote assistant has ruled out the obvious causes, yet reasoning in a batch of inherited conversations isn't reaching Claude. Those conversations were produced in a former vendor's account.

The origin of the blocks matters under preserved thinking, the feature that determines which returned thinking blocks Claude can use. The Claude API can drop blocks that come from an account that isn't in good standing. That possibility belongs on the checklist next to the account tie, under which blocks from Claude Fable 5.2, Claude Mythos 5.2, Claude Opus 5.6, Claude Sonnet 5.6, Claude Sonnet 5.5 and Claude Haiku 5.5 work only in the producing account or a linked one.

To see what happened, inspect `input_transformations` in the response, which lists the thinking blocks that the API dropped or let through. Keep sending the full history.